`user.interrupt` pauses the current outcome in a Claude Managed Agents (beta) session, an outcome being the goal that the agent iterates on while a grader applies a rubric. The outcome is marked `result: "interrupted"` and the session is left `idle`. From there it is ready for a new outcome or a conversational turn. This does not hold when the session is paused at its budget, where the event is ignored.